**Q: My worker log in the claude-quickstarts `openshell/` demo says `failed to download skill`, and `openshell logs` shows `DENIED` on `/v1/skills/...`. I'm guessing the demo's policy blocks that on purpose?**

Yes, it is expected. The demo's `policy.yaml`, which confines each NVIDIA OpenShell sandbox, allows only the six routes used by a session with no skills and no memory store. The demo covers neither feature, so requests to `/v1/skills/...` and `/v1/memory_stores/...` both show up as `DENIED`. The worker carries on without the skill.

For skills, the demo's runbook says to bake the skill files into the image. For memory, it says to use the `docker-memory/` demo in the same repository, which mounts the session's memory store in a Docker container and syncs edits back.